An architecture firm is adding a second Amazon S3 bucket for a new Claude workspace. The engineer considers two shortcuts: reuse the old setup file from the first bucket, or drop the new file into the first bucket's Terraform folder so both match.

Both are wrong for customer-owned storage in Enterprise Frontier Safeguards (EFS, in beta), which keeps Sealed Safety Data in your own bucket. For a new bucket, run only the file that the Claude Console's **Connect storage** dialog gives you. It creates seven IAM roles. An earlier file created roles with fixed names, such as `anthropic-efs-ingest`.

If the first setup has fixed-name roles and passed **Test setup**, leave it and its storage destination alone. Applying a seven-role file in its Terraform folder deletes the fixed-name roles and cuts off Anthropic's access. The new bucket needs a folder of its own.